**I'm new to this. My colleagues review Word documents by marking up edits and leaving comments in the margin. Can Claude fit into that, or does it just write fresh text?**

Writing fresh text is only one of its jobs. Claude for Word, the Word add-in in the Claude for M365 set for Microsoft 365, can draft, redline, and review documents. Redlining means marking proposed edits on an existing document. The add-in works with tracked changes, and it supports comment-driven editing, where comments in the document direct the edits. Both match the markup-and-comments process your colleagues already follow in Word.